**Q: Prerequisites for the Spring AI Brave Search MCP chatbot?**

The Java example from the Model Context Protocol (MCP) client tutorial needs five things:

* Java 17 or higher
* Maven 3.6+
* npm, which includes `npx`
* An Anthropic API key, for Claude
* A Brave Search API key

npm is on the list even though this is a Java project, because the example's server configuration launches the Brave Search MCP server with the `npx` command. Installing npm gives you `npx`, so it needs no separate install. The two keys come from different providers, and the example requires both. Keep them secure.